Built-in tools, MCP tools and custom tools can each be running while an agent in Claude Managed Agents goes on working, provided the session has the async tools beta enabled. The agent loses direct access to those tools in that session. It reaches them through short pieces of code that it writes and that execute on Anthropic's servers, and these are called scripts.